Mock job interviews in a career-coaching app have two phases. Claude first plays the interviewer and then gives feedback. To switch phases, the code replaces the text of the `system` field and sends the next Claude API request, and that turn is noticeably slow to begin.

Rewriting `system` edits content that was already sent, which can restart the prompt cache. The prompt cache is what lets a call skip reprocessing the earlier, unchanged part of the conversation.

A mid-conversation system message fits this case. The app leaves `system` as it was and adds the feedback instructions as a new system message at the current point in the conversation. History stays append-only, meaning that content is only ever added at the end. The developer checks the Mid-conversation System Messages documentation for availability and parameters, then confirms in the usage data that cache reads continue across the switch.